Customers of an online bike shop report that the menu "looks wrong" on some screens, and the shop's part-time developer can't reproduce the fault on her own monitor. She needs a first step.

Anthropic's article "Build responsive web layouts" advises starting by identifying the exact viewport width where the navigation breaks, using browser responsive mode. In practice, she opens the browser's dev tools, switches to responsive design mode, and drags the viewport width until she finds the pixel where things go wrong.

The article lists the common issues to watch for:

- navigation items wrapping unexpectedly
- insufficient space for menu text
- dropdown menus extending beyond viewport boundaries

With the width and the symptom known, the article's next suggestion is to ask Claude to analyze the navigation structure so that it can suggest approaches.